Under two weeks was the time needed to bring Claude into the core scoring pipeline of one AI sales platform, according to an Anthropic case study. The team did not rely on a single model. It matched each task to Claude Haiku, Sonnet or Opus, depending on how complex the task was and what latency it required. The company that took this approach was Attention, which automates administrative work for sales teams.